A beekeeping supply co-op runs a Go service in which Claude turns members' hive inspection notes into tidy summaries. Its developer has four tracing settings on a sticky note and cannot remember which describe the whole client and which describe a single request.

The Anthropic Go SDK's OpenTelemetry options sort into two places. `option.WithTracerProvider`, `option.WithOpenTelemetryTracesContentMode` and `option.WithoutOpenTelemetry` configure a client, so they are arguments to `anthropic.NewClient`. `option.WithOpenTelemetryConversationID` can travel with one call, such as `client.Messages.New`, as a request option.

```go
client := anthropic.NewClient(
    option.WithTracerProvider(provider),
    option.WithOpenTelemetryTracesContentMode(option.OpenTelemetryContentModeContent),
)
quietClient := anthropic.NewClient(option.WithoutOpenTelemetry())

message, err := client.Messages.New(ctx, params, option.WithOpenTelemetryConversationID("conv_42"))
```

Here `provider` is the OpenTelemetry tracer provider, the object through which spans (timed records of operations) are created. The co-op sets the client options once at startup and supplies a conversation ID for each member's thread of notes.